**Q: How do I limit which tools my Claude Code subagent gets? And what does it get if I say nothing?**

Use the `tools` field in the subagent file's YAML frontmatter. You can write it as a comma-separated string or as a YAML list:

```yaml
---
name: code-reviewer
description: Reviews code for quality and best practices
tools: Read, Grep, Bash
---
```

Leaving `tools` out does not produce a subagent without tools. It then inherits every tool that is available to subagents. Check your spelling when you do write the list: if not one of the entries resolves to a real tool, the subagent usually fails to launch, and the error names the entries involved.